Legal precision and bias and fairness are separate criteria for assessing a legal summary from Claude. A summary meets the first when its terminology and its references to statutes, case law, or regulations are correct and aligned with legal standards. It meets the second when the legal arguments and positions are depicted in an unbiased, fair way. Both belong to the six suggested success criteria for legal summarization.